**Copy delta fields only when present (anthropic-sdk-ruby)**

When the stream accumulator in the Anthropic Ruby SDK folds a delta event into the message it is building, CLAUDE.md says it should skip fields the delta does not carry. Copying an absent field would assign `nil`, after which the following typed read of that field raises. Declaring the field `nil?: true` offers no protection. The poisoning comes from passing `nil` through one of the SDK's generated setters.